**Two routes into self-hosted Claude Managed Agents**

Getting access to self-hosted Claude Managed Agents depends on whether an organization you belong to has been granted it. For a first request, contact the Anthropic account team that works with you. For a newcomer to an organization that holds access already, the steps are signing in and switching to that organization, both done in the Claude Console.